Code that manages tunnels through the Admin API endpoints at `/v1/organizations/tunnels` keeps working for the length of a migration window, but those endpoints have been superseded. Their successor in the Claude API is the Tunnels API, whose paths start with `/v1/tunnels`, as in `/v1/tunnels/{tunnel_id}/certificates`. Anyone migrating should know that the newer API is in research preview, so it can change with no deprecation period.